**Q: We run Claude Desktop on 3P. Can we skip the cloud provider and have it call Anthropic directly? I assume our data-residency position stays the same either way.**

You can send inference directly to Anthropic, but that assumption is wrong. Set the configuration key `inferenceProvider` to `anthropic`, then choose how users authenticate. Claude Desktop on 3P will use Anthropic's Claude API in place of a Claude deployment hosted by a cloud provider.

With that value, inference traffic goes to Anthropic's API endpoints and no longer stays within your cloud provider. The data-residency and compliance statements in the Claude Desktop on 3P documentation do not apply when `inferenceProvider` is `anthropic`, so don't rely on them for this setup.